**Handover Note: The MCP Tunnel Test Box You Are Inheriting**

Priya,

You now own the VM running our MCP tunnel stack under Docker Compose with programmatic access. MCP tunnels are still a research preview on Claude Platform. Everything lives in `mcp-tunnel/`.

Please leave the ownership of `data/` alone. The tunnel containers run as UID `65532`, which is not root, and they need write access there. If you rebuild the box, run `sudo chown 65532:65532 data` early. The `setup` service mounts it writable as `./data:/data`. The proxy gets two read-only mounts:

```yaml
    volumes:
      - ./config/mcp-proxy.yaml:/etc/mcp-gateway/config.yaml:ro
      - ./data:/data:ro
```

I kept the reference runtime settings. Both `mcp-proxy` and `cloudflared` have `restart: unless-stopped` and `stop_grace_period: 30s`, and their logging options are `max-size: "10m"` with `max-file: "3"`.

The hardening is also unmodified: SHA-256 digests on the images, non-root user, read-only filesystem, all Linux capabilities dropped, no privilege escalation. Anthropic offers this as one reference approach, so fitting it to our security requirements is our job, and I have not done that review yet.

We had no MCP server to test with, so the extra service is the Python sample:

```yaml
  hello-mcp:
    image: python:3.13-slim
    working_dir: /app
    volumes:
      - ./hello_server.py:/app/hello_server.py:ro
    command: sh -c "pip install --quiet mcp && python hello_server.py"
    restart: unless-stopped
```

Inside `hello_server.py`, `MCPServer("hello-server")` registers one `@mcp.tool()` function named `hello`, and the server starts with `mcp.run(transport="streamable-http", host="0.0.0.0", port=9000, stateless_http=True)`. As you can see above, this block has no digest pin and none of the hardening keys that the three tunnel services carry.

Tomas